Managed settings on a computer are where an admin sets the credential for a machine that must keep its own, such as a CI runner, when the organization uses in-app cloud provider sign-in (Google, Workforce Identity or Entra ID) for Claude Code. The same managed settings must also name the organization. If they carry the credential without the organization's ID, the computer ignores the Enterprise Admin Console completely.